**I've attached the hemoglobin structure and the variant notes to Claude for the AI Fluency for Scientists exercise. What do I ask?**

Lesson 34 of this Claude Academy beta course supplies this prompt:

```
Here are two very different datasets about human hemoglobin: its 3D structure, and notes on the known variants of its beta chain.

Bring them together. Read the note on each variant, group the variants by the effect it describes, and show them on a 3D structure that I can rotate and click. Then tell me what pattern appears that I couldn't see in either dataset alone.
```

It requests grouping by effect, an interactive 3D view, and a pattern that emerges only from combining the two.